Mei has a solid analysis of past deals from Claude, drawn from her company's CRM, but win rates and cycle lengths are not things she can say out loud to a buyer. Her earlier attempts at call scripts came out stiff, and she abandoned them mid-call.

As a follow-up in the same conversation, Claude can turn the patterns from comparable wins into talking points for her next call. The prompt can set how many she wants and how they should sound. For example: "Based on the patterns from similar healthcare deals, create 5-6 talking points I can use in my next call. Focus on approaches that worked in comparable wins. Make these conversational, how I'd actually say them, not formal scripts." The request builds on the CRM deal analysis, so Mei runs that first.